# Worked example: timing the move to a new EFS workspace

Priya administers an organization on Claude Models on Google Cloud (Anthropic managed) and is setting up Enterprise Frontier Safeguards (EFS), a beta feature that covers every request to every model in a workspace where it is on. She has finished the first two parts of setup: she added cloud resources, and she turned on EFS for a new workspace. No other workspace sends data to her Cloud Storage bucket. The third and last part, checking the setup, goes like this.

**14:00.** Priya sends several test prompts that contain no sensitive data. Each one carries the ID of the new workspace, the same ID that her application must use later for any request that EFS should cover.

**14:12.** A new object appears in her organization's folder of the bucket, under `safeguards-data/slab/`. It is Sealed Safety Data, one of the kinds of data that EFS stores in the bucket. Its arrival says nothing about Transcripts or Safety Cases, which have their own storage setting.

**14:15.** On the Workspaces page of the Claude Console, she selects the workspace and sees her bucket next to **Cases, transcripts** under **Data retention**. Had the entry been absent or different, she would have contacted her Anthropic account team and held back real traffic.

**14:22.** Ten minutes have passed since the first new object arrived. The wait is counted from 14:12 and not from her first request at 14:00. Up to this point, production requests stayed on the existing workspaces and the new one received only tests.

The times are illustrative, and the first object can arrive sooner or later than it did here. The 10-minute wait also gives no answer when another workspace already writes to the same bucket; that case calls for asking the Anthropic account team first.